What can be edited on a stored credential after it exists? In Claude Managed Agents vaults (beta), you may overwrite the secret and change the label, which is the `display_name` field. Environment variable credentials allow one more edit: choosing whether the secret is substituted into request headers or the request body. That edit merges field by field, so a field left out of the update keeps its current value. The object that carries this choice is `injection_location`, with the fields `header` and `body`.